A team that makes a code-migration assistant wants Claude to have a goal for the size of a whole job, from reading the first file to writing the final summary. Their workaround on the Claude API was to keep lowering the output cap on each call, yet a job with many file lookups still had no overall target.

A task budget is the feature that fits. It gives Claude a target for the turn. In a tool loop, where Claude calls a tool, receives the result and continues, the turn is the full sequence of requests up to Claude's complete response. User messages that hold tool results belong to that same turn.

The cap they were adjusting, `max_tokens`, cannot do this job, because it limits each request separately. The team should use a task budget for the turn-wide target and keep `max_tokens` for individual requests.